**Q: My regression suite passes `agent=agent.id` in Python, and results shift whenever someone edits the agent. How do I lock Claude Managed Agents sessions to one configuration?**

The string shorthand `agent=agent.id` uses the agent's latest version at the time the session is created, so each edit to the agent reaches your next run. Pass an object with an explicit version to pin it:

```python
session = client.beta.sessions.create(
    agent={"type": "agent", "id": agent.id, "version": agent.version},
    environment_id=environment_id,
)
```

`version` is an integer, not a string. Both `agents.create()` and `agents.update()` return it, so store the number alongside the agent ID and have the suite reuse that stored value. Agent versions are immutable, which means later updates don't alter the version you pinned.